# How to take a proposal to the MCP Registry Working Group

The MCP Registry Working Group (WG) maintains the official catalog and API for publicly available Model Context Protocol (MCP) servers. These steps help a contributor prepare a change.

**1. Identify the artifact that the change touches.** A change to how a registry exposes server metadata concerns the Registry API Specification. This OpenAPI spec applies to any registry, private ones as well as the official one. A change to how a server's identity, packages, runtime configuration, or capabilities are described concerns the `server.json` schema.

**2. Check for Server Card impact.** The `server.json` schema is coordinated with the Server Card Working Group so that the Server Card format stays a coherent subset of it, and a schema proposal has to respect that relationship.

**3. Work out the approval path.**

| Kind of decision | Authority |
| - | - |
| Technical design within scope | WG consensus |
| Additive spec change | WG consensus, then Core Maintainer approval |
| Breaking or fundamental spec change | WG consensus, then Core Maintainer approval plus wider review |
| Scope expansion | Core Maintainer approval required |

**4. Find the group.** Its Discord channel is `#registry-dev`. A working session is held weekly, lasts 30 minutes, and is devoted to technical discussion, triage, and proposal review. Radoslav Dimitrov of Stacklok is the Lead.